**Q: I'm new to this. I have an AI agent and I'd like to try a couple of prompts and models on different users. Can Claude help me manage that in LaunchDarkly?**

Yes, through the AgentControl skills of the LaunchDarkly plugin. AgentControl works with configs for your agents, and Claude can create and update those configs. Different models and prompts are tried as variations of a config, which is how you would compare your options. Claude can also attach tools for function calling, and it targets variations to the right users, so that a chosen group of people receives a chosen model and prompt combination.